**Two routes to `program_error`**

`program_error` has two documented causes when it ends a Claude Managed Agents workflow run (beta). One is a broken rule: after the start, the server discovers that the agent-written workflow violates a rule other than a limit, and it sends a `workflow_run.error` first. The other is a failed thread: retries after rate limiting or model overload were exhausted, and the workflow let that failure end the run. For a failed thread, `program_error` doesn't state the cause, so the failed threads' events need reading.